AR aging, the age of unpaid invoices in accounts receivable, has three default colors in the business-pulse skill of Anthropic's Small Business plugin. Green means no invoices are past 31 days. Yellow applies when any invoice is 31–60 days past due. Red applies when any invoice is 60+ days past due, or when the total in the 61+ day bucket is more than 10% of AR.